**Preventing unsandboxed commands in Claude Code's Code Mode**

*Can Code Mode scripts ask to skip the sandbox? How do I prevent that?*

They can. In Code Mode, the experimental Claude Code feature where Claude writes JavaScript to make tool calls, the code can request that a shell command run unsandboxed. Turn on strict sandbox mode, and such commands stay in the sandbox despite the request.

Don't count on auto mode to inspect that command individually. In auto mode, the classifier looks at the piece of code that contains the request, and the shell command receives no review of its own.